A platform administrator, Ingrid, keeps a spreadsheet of the integrations her teams have registered. It relies on people remembering to message her, and it is usually out of date.

She can build the timeline from the Claude Compliance API activity feed instead. Three activity types follow an OAuth app through its life: `platform_oauth_app_created` when the app is created, `platform_oauth_app_updated` when it is changed, and `platform_oauth_app_revoked` when it is revoked.

```
GET /v1/compliance/activities?activity_types[]=platform_oauth_app_created&activity_types[]=platform_oauth_app_updated&activity_types[]=platform_oauth_app_revoked
```

All three carry a required `oauth_app_id` field containing the app's tagged ID, so Ingrid uses it as the key that joins an app's records together. Her script keeps paging until `has_more` is `false`, because short pages can occur before the end. The `activity_types[]` filter cannot be combined with `exclude_activity_types[]`.